User profiles attribute Claude requests to end customers, and on Amazon Bedrock, Vertex AI and Microsoft Foundry they are set up in a fixed order:

1. Create the profiles in a Claude API organization. For Bedrock and Vertex AI, one on Claude Platform on AWS also works.
2. Link the cloud account to that organization: the AWS account, the Google Cloud project, or the organization that holds the Foundry resource.
3. Send the profile's `uprof_` ID with requests.

On Foundry this applies only to deployments hosted on Anthropic. On Bedrock only certain models and endpoints take the ID, and elsewhere it can return a 400.